Someone reading a teammate's shell history might see options such as `--prune`, `--upgrade` or `--lock-file` and want to know which Claude Platform command takes them. Those three, together with `--force`, `--yes` and `--dry-run`, are among the flags of a single command in Anthropic's `ant` CLI. It is the one recommended for keeping agents, environments, skills, memory stores, vaults and deployments as files: `ant apply`.